**Checking my logic for Zoom Video SDK for Windows: a resumed screen share gets subscribed the same way as a newly started one, and only a stop unsubscribes?**

That matches the handling in the Zoom plugin's Windows Video SDK skill. Inside `onUserShareStatusChanged`, `pShareAction->getShareStatus()` returns the status and `pShareAction->getShareCanvas()` returns `shareCanvas`. For `ZoomVideoSDKShareStatus_Start` or `ZoomVideoSDKShareStatus_Resume`, subscribe:

```cpp
shareCanvas->subscribeWithView(shareWindow_, 
    ZoomVideoSDKVideoAspect_Original);
```

For `ZoomVideoSDKShareStatus_Stop`, unsubscribe:

```cpp
shareCanvas->unSubscribeWithView(shareWindow_);
```

`shareWindow_` is the window that displays the share. The skill checks that `shareCanvas` is non-null before either call. Its share subscription passes the window and the aspect value `ZoomVideoSDKVideoAspect_Original`.